For apt on Ubuntu or Debian to find the `claude-desktop` package, it needs a source entry for `https://downloads.claude.ai/claude-desktop/apt/stable` that names Anthropic's verified signing key. The following line creates that entry:

```bash
echo "deb [arch=amd64,arm64 signed-by=/usr/share/keyrings/claude-desktop-archive-keyring.asc] https://downloads.claude.ai/claude-desktop/apt/stable stable main" | sudo tee /etc/apt/sources.list.d/claude-desktop.list
```

Running it registers the Claude Desktop apt repository, the install source for the beta Linux version of the Claude desktop app.